One tool appears on the Claude marketplace page for Scite, the listing whose tagline is "Evidence-based answers grounded in research." Someone checking which tools Scite lists before adding it to Claude will find a single name under the Tools heading of that page, and the name is `search_literature`.